**Hi, I'm new to all this. I started asking about Zoom Rivet, but really I care about how my Team Chat app's cards and commands behave, and later I want to embed meetings or video. Does the Zoom plugin's Rivet skill handle those?**

It points Claude elsewhere for both. The `rivet-sdk` skill, part of the partner-built Zoom plugin for Claude, covers Zoom Rivet as a server-side framework. When your focus is Zoom Team Chat app cards or command behavior, it tells Claude to chain with the `team-chat` skill. When you need an SDK embed, meaning the Meeting SDK or Video SDK client runtime, it tells Claude to route to the `meeting-sdk` or `video-sdk` skill.